The founder of a genealogy research service sells family-tree investigations at a flat fee and needs each one to stop near a fixed dollar cost. A contractor suggests telling the model how many tokens it may use and trusting it to pace itself.

Claude Platform has two different features here. Task budgets belong to the Messages API: they are advisory, counted in tokens, and used by the model to self-regulate within one agentic loop. Session budgets belong to Managed Agents (beta): they are hard caps in US dollars, written in cents, on a single session, and the platform enforces them.

A dollar ceiling per investigation calls for a Managed Agents session created with a `budget`, where an `amount` of `"500"` means $5. The request in flight at the cap still completes, so cost can land a fraction over. The Messages API doesn't offer session budgets; code built there uses task budgets instead.